**Looking for the built-in webpage's address**

A museum's developer runs an agent that drafts exhibit labels. A curator has heard that the server comes with a webpage and asks for the link and a password. The developer can find no separate web port to send her.

None is needed. Self-hosted Claude Managed Agents serves that webpage, the console, on the same address and port as API requests, which by default is `127.0.0.1:8400`. It is on by default, and the operator can turn it off. Because the default address is reachable only from the same machine, the curator can't open it from her laptop until the developer changes the address with `server.addr`.

Loading the page takes no credential, so anyone who can reach the address sees it. Doing anything inside the console is different: the curator has to sign in through the museum's identity provider.